**Q: For Cowork's OpenTelemetry export, where does the traffic originate? I figured everything came from Anthropic, so I haven't thought about whether employee laptops can reach our collector.**

You do need to think about that. By default, Cowork runs the OpenTelemetry (OTel) exporter on the user's own device, and events travel over that device's network connection. Your collector therefore has to be reachable from your users' machines. Anthropic's servers are the origin only for Cowork sessions that run in the cloud, and receiving those events requires a collector reachable from the public internet. Monitoring is available on Team and Enterprise plans, and sessions on a user's computer need Claude desktop app version 1.1.4173 or later.